Where to find a round's cost and guardrail numbers in an eval hill-climb of a Claude app depends on which report was built. The lite report will not show them, since it covers just the primary metric; there, guardrail, perf, `$/run` and `spend` values come from the status table written in markdown. The full viewer presents the same table interactively, with sorting and a diff drawer reachable in a click. That view is its Summary tab, addressed as `report.html#tab=summary`.